Three teams at a city parks department share one internal Model Context Protocol (MCP) server for field reservations, and none of them writes Python. Each needs to know which package lets its code talk to that server so that the server's tools can be wrapped as custom tools in Claude Managed Agents (beta).

An MCP SDK is installed alongside the Anthropic SDK:

- Ruby: `bundle add mcp faraday event_stream_parser`
- Rust: `cargo add rmcp --features client,transport-streamable-http-client-reqwest`
- PHP: `composer require mcp/sdk`
- Java: the dependency `com.anthropic:anthropic-java-mcp`
- C#: `dotnet add package ModelContextProtocol`
- Go: `go get github.com/modelcontextprotocol/go-sdk`
- TypeScript: `npm install @modelcontextprotocol/sdk`

One limit affects how the teams split the work: `EnvironmentWorker`, the SDK worker that serves the tools from a self-hosted sandbox, is available only in the Python, TypeScript and Go SDKs.